**Q: We log why Claude API requests get refused. Can I assume every model sends back the same set of reasons?**

Don't assume that. The reason-like value that you're logging is the refusal category, which a Claude API refusal carries. Anthropic's "Refusal categories" reference gives three things for each category value: what it covers, which models return it and how to handle it.

Because the models are specified value by value, check which categories apply to each model that you call before you build the logging schema. The handling guidance is also given per value, so the same field can drive your application's response to a refusal as well as your logs.